**I'm writing an MCP client in TypeScript. How do I point it at a local server that needs command-line arguments?**

Pass the whole launch command as an array of strings. The Model Context Protocol (MCP) "Build an MCP client" tutorial, which needs the TypeScript MCP SDK 2.0.0 or higher, gives its `MCPClient` class a `connectToServer(serverCommand: string[])` method for this. The first element is the command that starts the server, and the remaining elements are its arguments:

```typescript
async connectToServer(serverCommand: string[]) {
  this.transport = new StdioClientTransport({
    command: serverCommand[0],
    args: serverCommand.slice(1),
  });
  await this.mcp.connect(this.transport);
}
```

Here `this.mcp` is the SDK's `Client` object from `@modelcontextprotocol/client`, and `StdioClientTransport` is imported from `@modelcontextprotocol/client/stdio`. The tutorial's full method wraps these lines in a `try` block that logs a connection failure and rethrows the error.